A museum's communications officer wants help writing better posts for the museum's Bluesky account, but she wants to know first whether the tool would connect to the account and publish on its own. Bluesky Posts Skills by Automations.app, a plugin in the Claude marketplace, does neither. It has no live integration with Bluesky and does not post.

The plugin consists of fifteen workflows, all of them instruction-only, meaning that they supply writing instructions rather than a connection to the network. Together they cover drafting, accessibility, threads, editorial planning, public evidence and review. To use them, the officer adds the plugin with the "Add to Claude" button on its marketplace page. Whatever she drafts or reviews with the fifteen workflows stays unpublished until she posts it to Bluesky herself.